`text_editor_20250728` and `text_editor_20250124` are the two versions of the text editor tool, a client tool on the Claude API whose calls your application executes. They are model-keyed, so the target model decides which one applies. `text_editor_20250728` serves Claude 4 and later models, while `text_editor_20250124` serves earlier ones. Neither version needs a beta header.